One pull request for a spreadsheet-formula helper contains two repairs. It stops deleting `tools` on the final turn, and it stops lifting mid-conversation system messages into the top-level `system` field. Both changes had been costing Claude its earlier reasoning, and the author wants them merged together.

Split the pull request. Each repair addresses a separate cause of prefix mismatch under preserved thinking on the Claude API, where a replayed `thinking` block is valid only if the conversation before it is unchanged. Two causes fixed in a single diff cannot be attributed separately, so nobody learns which one moved the numbers, and they cannot be reverted separately either.

Ship one cause per diff and re-measure each time: merge the first repair, count the conversations that still break, then merge the second and count again.